**Modeling a webhook endpoint in your own code**

Typing a Claude API organization webhook endpoint (beta) takes one list of strings and otherwise plain strings. The list of subscribed event types is `enabled_events`. The delivery address is `url`, the on-or-off value is `state`, Anthropic's explanation for turning it off is `disabled_reason`, and the secret is `signing_secret`. Your own optional label and notes go in `name` and `description`. Three values come from Anthropic: the `wep_`-prefixed identifier in `id`, the creation time in `created_at`, and the time of the last change in `updated_at`.